**I'd like to check my `/v1/oauth/par` payload for Sign in with Claude against a known-good one. Could you paste the full set of keys? We may also ship a public client later.**

This is the JSON body from the Python example of a pushed authorization request, posted to `https://auth.claude.com/v1/oauth/par`:

```python
{
    "response_type": "code",
    "client_id": CLIENT_ID,
    "redirect_uri": REDIRECT_URI,
    "scope": "openid email",
    "state": state,
    "nonce": nonce,
    "code_challenge": code_challenge,
    "code_challenge_method": "S256",
    "client_assertion_type": JWT_BEARER,
    "client_assertion": client_assertion(),
}
```

The uppercase names are constants in your own code, and `client_assertion()` returns the short-lived JWT that your identity provider issues to authenticate your app. A public client has no such JWT, so it sends the first eight keys and omits `client_assertion_type` and `client_assertion`. An app with a client secret sends `client_secret` in place of those two. The feature is in beta, so parameters can change.